**Q: I work in operations and have never opened a terminal in my life. A colleague told me anything where Claude works on files is really for programmers. Will the "Introduction to Claude Cowork" course on Claude Academy be over my head?**

Your colleague is mistaken about this course. "Introduction to Claude Cowork" needs no coding experience and no command-line experience. The only skill it asks for is comfort with everyday desktop apps. It is aimed at knowledge workers who move information between files, apps, and tools, and it teaches Claude Cowork, where you describe a task and Claude plans and executes it. You do need a paid Claude plan (Pro, Max, Team, or Enterprise), plus the Claude desktop app for the lessons on local folders.